Priya, a high school chemistry teacher, keeps getting the same question from students and parents: what can these AI tools really do, and where do they fall short? Her answers so far come from her own trial and error, and she would prefer to study the topic before the next parent evening.

On Claude Academy, the course "AI Fluency for pK–12 Educators" has a part named "How AI works." That part contains one lesson, "AI capabilities and limitations," whose title matches the question Priya keeps hearing. To find it, she opens the course and looks in the lesson list under "How AI works," which sits between the "Introduction and AI Fluency framework" part and the "Using AI responsibly" part. If she takes the course in order, "AI capabilities and limitations" is the lesson that follows "Explore!"